Does it matter which AWS route a request takes when tool arguments should appear as Claude writes them? For availability it does not. Amazon Bedrock (bedrock-runtime), Claude Platform on AWS and Amazon Bedrock all support this through the Messages API, for any Claude model. The server sends the input without buffering or JSON validation, which means that the concatenated fragments are not guaranteed to parse. The name of this feature is fine-grained tool streaming.